The `ripgrep` package is what you install when the binary bundled with Claude Code doesn't run and search stops finding files. The install command depends on the platform.

macOS:

```bash
brew install ripgrep
```

Ubuntu/Debian:

```bash
sudo apt install ripgrep
```

Arch:

```bash
pacman -S ripgrep
```

Once the package is in place, set `USE_BUILTIN_RIPGREP` to `0` so that Claude Code uses it.